To make replies feel snappier, the builder of a live sports-trivia bot added one setting to every Claude request:

```
speed: "fast"
```

Normal questions still work. However, whenever the main model declines and the SDK moves on to a backup model, that second attempt now returns a 400 error.

The setting turns on fast mode, and it is a common cause of this failure with client-side fallback, the beta Claude Platform SDK middleware that retries a refused request on listed fallback models. A retry reuses the settings of the original request, so `speed: "fast"` travels along to a fallback model that might not accept it.

The developer checks that the error names `speed`, then edits the backup model's entry in the fallback list. As with any rejected field, the entry can give `speed` another value, or `null` to drop it from the retry.